**When do I outgrow an in-memory graph, and will switching to a database force me to rewrite the Claude prompts?**

NetworkX, the Python library that holds the graph in memory in the Claude Cookbook knowledge graph guide, is fine up to a few hundred thousand edges. Past that size, move the graph to a property graph database such as Neo4j or Neptune, or to Postgres tables. The schema maps directly onto either option.

No rewrite is needed for the Claude side. The code that extracts entities and relations, and the code that resolves name variants into canonical entities, both stay the same. Only the persistence layer, the part that stores the graph, changes.